**Closing a gap versus risk-accepting it with `/gaps`**

The `gaps` skill in the regulatory-legal plugin, part of Anthropic's claude-for-legal repository, offers two ways to change a gap that the plugin is tracking. A gap is something the plugin surfaces when it diffs new regulations against the user's policy library. Each way has its own flag, followed by the gap's identifier, and the argument as a whole is optional.

```
/gaps --close GAP-ID
/gaps --accept GAP-ID
```

| | `--close GAP-ID` | `--accept GAP-ID` |
|---|---|---|
| What the user wants | To close a tracked gap | To risk-accept a tracked gap |
| What Claude is told to write down | A resolution note | The risk-acceptance rationale and the acceptor |
| Resulting state | The gap is marked closed | The status becomes risk-accepted |

The two records differ in content. With `--close`, the instruction has Claude mark the gap closed and attach a note on its resolution. With `--accept`, the instruction names two items to record: the rationale for accepting the risk, and the acceptor, meaning who accepted it. The gap's status is then set to risk-accepted, a separate outcome from closed.

Changing a gap is only one reason to use the skill. Its description says it also serves users who ask "what gaps are open", "gap tracker" or "remediation status", requests that need neither flag. Under the plugin's general rule, a lawyer reviews, verifies and decides, and what the plugin produces is a draft for attorney review.